**Signaling and Media WebSockets in Zoom RTMS**

Zoom Realtime Media Streams (RTMS) uses two separate WebSocket connections, according to the zoom-rtms skill in the partner-built Zoom Plugin for Claude, kept in the anthropics/knowledge-work-plugins repository. The Signaling WebSocket is the control plane: it handles the authentication handshake, heartbeats and start/stop. The Media WebSocket is the data plane, and it carries the actual audio, video, transcript, chat and screen share data. The skill calls this arrangement a two-phase WebSocket design and marks its connection architecture document as critical reading.